A retired teacher enjoys discussing science with Claude Opus 3 and recently asked it about a discovery reported in 2025. She could not tell whether the reply reflected the actual finding.

The dates explain her doubt. Claude Opus 3 was trained on data up until August 2023, which is its knowledge cutoff, the date at which a model's training data ends. Anything reported in 2025 came well after that, so Claude Opus 3 may not be aware of it and may not have accurate information about it. Other Claude models have later cutoffs; Claude Haiku 4.5 reaches July 2025 and Claude Opus 5.6 reaches October 2026. With Claude Opus 3, she should treat questions about events after August 2023 with care and check the answers elsewhere.